**Porting the Security posture burst rule into your SIEM's query language**

Anthropic's sample detection rules for Security posture are descriptions with queries in no particular language, so each one needs translating before a security information and event management (SIEM) system can run it. The rule for one person making many attestation changes takes the most care. Its sample form, over Compliance API Activity Feed activities, is:

```sql
type == "org_security_control_attestation_updated"
AND actor.type == "user_actor"
| group by organization_uuid, actor.user_id over a sliding 1 hour of created_at
| where count(distinct id) >= 10
```

1. **Map the names.** The samples use Activity Feed field names plus `stored_at`, which stands for when you stored an activity. Point `stored_at` at whatever your SIEM records for that moment. Any other name in a sample query is your own list or alias.
2. **Replace the example numbers.** Ten changes and one hour are illustrations. Pick a threshold and window from what is usual in your organization's activity.
3. **Keep the window on `created_at`.** That field reflects how fast the person worked. A window on storage time would reflect how fast your ingestion ran.
4. **Depart from the default range.** A rule normally covers only the time since its last completed run, by `stored_at` rather than `created_at`, because activities can arrive late; the sample queries omit that range. This rule says otherwise: it counts over every activity you stored.
5. **Gate the alert.** Raise it only for a group containing at least one activity stored since the rule's last run. A late activity then joins a burst whose other activities were stored earlier and can push the count over the threshold.